The Getty Images MCP server for Claude, an integration for finding and licensing images and videos in a conversation, includes five licensing-related tools:

- `license_image`
- `license_video`
- `get_available_download_sizes`
- `get_rights_faq_answer`
- `list_my_products`

These names are given in the Tools list on the server's page in the Claude marketplace on claude.com.